**Integration test drops the start of the agent's activity**

*Our Go test posts a prompt to a Claude Managed Agents session, runs some setup, then subscribes to events. Early ones never arrive. Should I add retries?*

Retrying won't recover them, because the order is the cause. The session's SSE (server-sent events) stream delivers only events that occur after it opens, so anything happening between your send and your subscription is missed. Use the "stream-first" order: open the stream, then send.

```go
stream := client.Beta.Sessions.Events.StreamEvents(ctx, session.ID, anthropic.BetaSessionEventStreamParams{})
defer stream.Close()

if _, err := client.Beta.Sessions.Events.Send(ctx, session.ID, anthropic.BetaSessionEventSendParams{
    Events: []anthropic.BetaManagedAgentsEventParamsUnion{{
        OfUserMessage: &anthropic.BetaManagedAgentsUserMessageEventParams{
            Content: []anthropic.BetaManagedAgentsUserMessageEventParamsContentUnion{{
                OfText: &anthropic.BetaManagedAgentsTextBlockParam{
                    Text: "Summarize the repo README",
                },
            }},
        },
    }},
}); err != nil {
    panic(err)
}
```

Then read events by looping on `stream.Next()`.